**Q: First time working with OAuth. What is a refresh token for in Claude's Linked billing, and do I even need one?**

Each connection to a customer's organization gives you an access token that bills only that customer and expires within 1 hour. A refresh token lets your back end get new access tokens without asking the customer to approve again. Whether you need one depends on how you bill. If your back end bills only with the operator service account's own credential, naming the customer's user profile, it doesn't rely on customers' access tokens, so leave **Offline access** off on the app's **Permissions** tab in the Claude Console. Linked billing is currently a beta feature.